Claude for Government Desktop, where Claude Code and Claude Cowork entered public beta on July 7, 2026, keeps conversation history locally on the agency-managed device. Inference, the running of the model to produce responses, takes place inside a FedRAMP High authorized environment. Anthropic also says that agencies get new capabilities on the same cadence as its commercial users.